Three things need to be in place before a website can offer customer-initiated collaborative browsing through Zoom's SDK: the Zoom account must have SDK Universal Credit, the developer must hold an SDK Key and its Secret, and there must be a token server that generates JSON Web Tokens (JWTs). This list of prerequisites for the Zoom Cobrowse SDK comes from the get-started guide in the cobrowse-sdk skill of the Zoom plugin for Claude.